**Making the next loan renewal follow the same steps**

Each renewal cycle asks an underwriter to repeat one loop: pull the borrower's data, test ratios against policy, update the spread and write the memo. To keep later deals in a portfolio on that sequence, the underwriter first gets the workflow working with Claude on a single deal. The underwriter then asks Claude to save the workflow as a skill, so that those steps apply when the following renewal comes up.